SIGTERM reaches a moving company's truck-loading agent, served by FastAPI and uvicorn, and the process lingers with a request still open. The developer wants cleanup to run and the wait to have a limit.

A Python webhook handler for Claude Managed Agents self-hosted workers (beta on the Claude API and Claude Platform on AWS) needs two settings here. First, await the cleanup function from the ASGI lifespan shutdown, the code after `yield` in a FastAPI lifespan, which uvicorn runs on SIGTERM. In Anthropic's sample, `inflight` is the set of running work tasks:

```python
async def shutdown() -> None:
    for task in inflight:
        task.cancel()
    await asyncio.gather(*inflight, return_exceptions=True)
```

Second, set uvicorn's `--timeout-graceful-shutdown`. uvicorn lets open requests finish before it runs the lifespan hook, and the sample holds each request open while queued work runs. The option puts a bound on that wait.